A business school student is preparing a talk on young companies that make AI answers checkable for banks and funds, and she wants one example with named founders and a known technical setup. Kepler fits. It is a startup founded in 2025 by Vinoo Ganesh, its CEO, and John McRaven, its CTO. The two built deterministic infrastructure, meaning systems whose results are computed by fixed logic instead of generated by a model, to act as a trust and verification layer for AI in financial services. Kepler's stack is AWS, Rust, Python and containers for orchestration. For a citation, she can point to Anthropic's profile "How Kepler built verifiable AI for financial services with Claude," published April 30, 2026 in the series "How startups build with Claude," which highlights startups transforming their industries with AI.